**`${CLAUDE_PLUGIN_ROOT}` for paths in a plugin's MCP server**

`${CLAUDE_PLUGIN_ROOT}` is the variable that Claude Code plugin authors use to write paths to files inside the plugin. It matters because Claude Code copies an installed plugin into its cache, and a path that only works from the source directory breaks there. Use it when your plugin's MCP server starts under `--plugin-dir`, which loads the plugin from its source directory, but fails once the plugin is installed. Paths that reach outside the plugin directory are a separate problem.